**Q: What exactly goes into "Chat and Cowork unified"? Does the Cowork desktop app count?**

Yes, the desktop app counts. On Team plans, Chat and Cowork unified is the reporting line for the new unified Claude experience, and it collects three kinds of activity from a member who has access: their chats, their cloud sessions, and their use of the Cowork desktop app. A cloud session is the mode a chat moves into when a task needs to run code or work with files in an Anthropic-managed cloud environment. The line therefore isn't limited to cloud work, since ordinary chats and Cowork desktop use land there too.